# Review comments on a plan to support a Beta MCP extension

A team proposes adding a Beta extension to its Model Context Protocol (MCP) client. The reviewer checks the plan against SEP-3392 (Extension Lifecycle), the Final process proposal created 2026-09-25 that sorts extensions into Experimental, Beta and Stable stages.

**Plan: "Once the extension is negotiated, we parse its data without further checks."**

Changes requested. Successful negotiation shows that both peers know the extension's identifier, and it does not prove that they built against the same revision. Experimental and Beta extensions may make breaking changes while keeping one identifier. Our client and a server built against a different revision could therefore negotiate the extension and then misread each other's data. Validation of extension data is a MUST for implementations, a requirement that comes from SEP-2133, the earlier extensions proposal.

**Plan: "We ignore the extension's `revision` setting."**

Changes requested. Where an extension has a `revision` setting, it lets a peer refuse a revision that it does not know. Refusing an unknown revision protects us from the misparsing described above. The setting is not always present, so it supplements validation and cannot replace it.

**Plan: "The extension ships enabled, and we will do the same for Stable extensions."**

Changes requested. MCP extensions remain disabled by default at each of the three stages, Stable included. Using one has to be a deliberate opt-in by the implementer.

**Revised plan.** The client keeps the extension off until it is explicitly enabled, validates all extension data it receives, and declines revisions it does not recognize whenever `revision` is available.